A half-written string is still a string. If Claude's streamed call to a weather tool is truncated so that `location` holds only part of a city name, a Zod rule of `z.string()` can accept it. In the TypeScript SDK's beta tool runner, schema validation therefore offers no guarantee against cut-off calls. The dependable signal comes after `finalMessage()`: a turn carrying a tool call is safe to continue only when it ended with `tool_use` or `pause_turn`. The field holding that value is `stop_reason`.